A data engineer wants her own Python code to inspect an agent's tool calls and block some of them, with a stated reason. In the Claude Agent SDK this is a `PreToolUse` hook.

The callback is an async function taking `input_data`, `tool_use_id` and a `HookContext`. The tool's name is under the `tool_name` key of `input_data` and its arguments are under `tool_input`. This trimmed version follows the Claude Cookbook scheduled repository reviewer:

```python
async def deny(input_data, tool_use_id, context: HookContext):
    tool_input = input_data.get("tool_input") or {}
    pattern = tool_input.get("pattern")
    if input_data.get("tool_name") == "Glob" and isinstance(pattern, str) and "{" in pattern:
        return {
            "hookSpecificOutput": {
                "hookEventName": "PreToolUse",
                "permissionDecision": "deny",
                "permissionDecisionReason": f"glob pattern may leave the repository under review: {pattern}",
            }
        }
    return {}
```

The `hookSpecificOutput` dictionary blocks the call, and `{}` is returned for calls the hook does not deny. She registers it in `ClaudeAgentOptions` with `hooks={"PreToolUse": [HookMatcher(matcher="Read|Grep|Glob", hooks=[deny])]}`.